Looking up one specific plugin version means GET /v1/organizations/plugins/{plugin_id}/versions/{version}, which the Anthropic Go SDK offers as `client.Organization.Plugins.Versions.Get`. Argument order deserves attention here: the string after the context holds the version. That differs from `Versions.New` and `Versions.List`, where the same position holds the plugin ID. The call produces an `*anthropic.PluginVersion`. In this example `params` is a prepared `anthropic.OrganizationPluginVersionGetParams`.

```go
// The string argument is the version, not the plugin ID.
v, err := client.Organization.Plugins.Versions.Get(ctx, version, params)
```